A team building on Managed Agents cannot have Claude loop over the team's tools through Anthropic's programmatic tool calling feature, because Managed Agents does not offer it. That capability, where Claude writes code that invokes your tools inside a code execution container and filters the results before they reach its context window, is reached through the Messages API on Claude Platform with a supported model.